**How much of my Claude Code usage goes to an MCP server or plugin?**

To learn what percentage of recent plan usage belongs to a particular skill, subagent, plugin, or MCP server, run `/usage` in Claude Code on a Pro, Max, Ultra, Team, or Enterprise plan and read the Attribution part. A request counts toward an MCP server only if it consumed a tool result from that server. If a server's percentage looks too large, check the Claude Code version: before v2.1.222, one call to a server caused all subsequent requests to be credited to it, inflating the figure.